Kofi has his identity provider's discovery address on the clipboard, ending in `/.well-known/openid-configuration`, and is about to paste all of it into the gateway sign-in settings for his newsroom's desktops.

He should trim it first. In the `inferenceGatewayOidc` object of Claude Desktop on 3P, `issuer` is an HTTPS issuer with OIDC discovery, entered as the discovery URL without `/.well-known/openid-configuration`. If the `issuer` value inside the discovery document ends with a slash, his value ends with a slash too.

The alternative is to leave `issuer` out and give two HTTPS endpoints, which are used together when no issuer is set:

```json
{
  "clientId": "<client-id>",
  "authorizationUrl": "https://idp.example.com/authorize",
  "tokenUrl": "https://idp.example.com/token"
}
```

The `inferenceGatewayOidc` key is deprecated in favor of `inferenceIdpOidc`, with no end date set.